**How to Evaluate a Local MCP Server with the mcp-builder Harness**

Anthropic's mcp-builder skill, in the anthropics/skills GitHub repository, provides an evaluation harness, `scripts/evaluation.py`. It tests an MCP server, which supplies tools to a language model, against a file of questions and expected answers. These steps cover a server that runs locally.

**1. Install the dependencies.** Use the requirements file:

```bash
pip install -r scripts/requirements.txt
```

A manual install is the alternative:

```bash
pip install anthropic mcp
```

**2. Set the API key.** Replace the placeholder with your own key:

```bash
export ANTHROPIC_API_KEY=your_api_key_here
```

**3. Prepare the evaluation file.** The format is XML. Each question sits with its answer in a `<qa_pair>` element, and all pairs sit inside an `<evaluation>` root:

```xml
<evaluation>
   <qa_pair>
      <question>Find the project created in Q2 2024 with the highest number of completed tasks. What is the project name?</question>
      <answer>Website Redesign</answer>
   </qa_pair>
</evaluation>
```

**4. Leave the server stopped.** With the stdio transport, the script launches and manages the server process for you. Do not run the server manually.

**5. Run the script.** Choose the transport with `-t`, name the command that runs the server with `-c`, give that command's arguments with `-a`, and end with the evaluation file:

```bash
python scripts/evaluation.py \
  -t stdio \
  -c python \
  -a my_mcp_server.py \
  evaluation.xml
```

**6. Pass environment variables if the server needs them.** Add one `-e KEY=VALUE` flag for each variable:

```bash
python scripts/evaluation.py \
  -t stdio \
  -c python \
  -a my_mcp_server.py \
  -e API_KEY=abc123 \
  -e DEBUG=true \
  evaluation.xml
```